`mcp_probe` and `refresh` are the two detail fields in a `vault_credential_validation` object, the response of `mcp_oauth_validate` in Claude Managed Agents (beta). That call diagnoses an `mcp_oauth` vault credential. `mcp_probe` describes the MCP handshake step that failed, giving a `method` and an `http_response` with `status_code`, `content_type`, `body` and `body_truncated`. `refresh` describes the attempted token refresh through its own `status` and `http_response`. This excerpt comes from an example response with `has_refresh_token: false`:

```json
"mcp_probe": {
  "method": "initialize",
  "http_response": {
    "status_code": 401,
    "content_type": "application/json",
    "body": "{\"error\":\"invalid_token\"}",
    "body_truncated": false
  }
},
"refresh": {
  "status": "no_refresh_token",
  "http_response": null
}
```